**`created_by` on the plugin and on every version**

`created_by` appears on plugins and on plugin versions in the Claude Enterprise Plugins API, and a script should check all of them before deleting a plugin as its pipeline's own. Each must look like this, with an `api_key_id` belonging to the pipeline:

```json
{ "type": "api_actor", "api_key_id": "apikey_01Nq9vN6rT2zH7uW4bX5mR8s" }
```

Read every page of the versions list. Any other value, `null` included, means no automatic delete. The inventory holds plugins that members or administrators add in claude.ai, and deleting permanently removes them along with versions other people added.